**Q: Our developers run Code sessions inside WSL from Claude Desktop on 3P. How does the folder allowlist apply there, and can Claude see the Windows drives?**

When a WSL session starts under `allowedWorkspaceFolders`, the managed key listing folders that Claude can use, Claude Desktop on 3P (third-party) checks the list inside the distro. There `~` also means the distro user's home. The session needs both bubblewrap and socat in the distro in order to start.

Shell commands can read the Windows drives under `/mnt`. To hide those drives, apart from any `/mnt` folders you listed, set `blockReadsOutsideWorkingDirectories`. Users can re-open them, however. Other Claude Code policy, such as server-managed settings or managed settings in the distro, can also replace Desktop's session settings and leave the session with no sandbox.